A school principal disagrees with a proposed change to the local timetable and wants to argue his case at length in the newspaper's comment pages. He has a position and some notes, but no finished article.

The `write-opinion` skill in TechWolf's Content Studio plugin writes or develops an opinion piece, which its description also labels "opiniestuk/op-ed." It is used when someone asks for opinion articles, newspaper pieces, or similar long-form opinion content. His newspaper article is one of those named cases, so he would ask for an opinion piece to be developed from his notes. The plugin keeps other formats in other skills: blog posts go to `write-blog-post` and LinkedIn posts to `write-linkedin-post`.